**Automatic code execution in apps that have a shell tool**

Automatic code execution is the sandboxed code execution that the Claude API's web search and web fetch tools enable on their own. In an application that already offers a client-side shell tool, it becomes a second execution environment, running in Anthropic's container and separate from the shell the developer controls. Claude has to tell the two apart, so system prompt instructions that separate the environments are especially important for this combination.